Several prediction programs agree that a designed protein sits neatly on its target, and a lab head reading the results wonders whether that counts as the finding being confirmed several times over.

It does not, according to the honest-limits language of binder-gauntlet, the miniprotein binder design skill in Anthropic's `life-sciences` repository. Its file `references/honest-limits.md` supplies this wording for the design dossier: "Every number in sections 1–5 is a structure predictor's opinion. The predictors used here and in design were trained on the same public structure database, so their agreement is correlated evidence, not independent replication."

The reason is the shared training data. The models that check a design and the models that helped create it learned from one database, so their agreement is not a set of separate confirmations. The lab head should read dossier sections 1–5 as predictions.